`hold space to speak` is a hint in the Claude Code input footer. It shows during the first three sessions with voice dictation enabled, whenever the prompt is empty. The hint reflects the current `voice:pushToTalk` binding, which is the dictation key, and updates if you rebind that key. Its text is the same in hold mode and tap mode. With a custom status line configured, the hint does not appear.